In remote Claude Code sessions, a pending loop does not keep the container alive, and so Claude Code 2.1.172 stopped promoting `/loop` in those sessions. That version also changed what signed-out users see when reviewing code. Someone not signed in to claude.ai is now told that the cloud review needs a claude.ai account, and the choice itself remains on display: the `ultra` option of `/code-review`.